A contractor is generating a permission list for a client's Zoom team-management tool. His script takes each team operation and writes out three versions: plain, with `:admin`, and with `:master`. A reviewer flags that some of the strings may not exist.

The reviewer has a point. In the granular OAuth scopes reference of the partner-built Zoom plugin (anthropics/knowledge-work-plugins), the Zoom User Groups endpoints list their scopes, the OAuth permission strings per endpoint, in two variants only: `:admin` and `:master`. No unsuffixed form is listed. "Get a group", for example, shows `group:read:group:admin` and `group:read:group:master`.

One endpoint breaks even that pattern. "Add group admins" lists a single scope:

```
group:write:administrator:admin
```

To match the reference, the contractor drops every unsuffixed `group:` string and removes the `:master` version generated for adding group admins.